Kwame has just inherited a university department's website and knows little about how it is arranged in Agility CMS. Before changing anything, he wants a picture of which sites he can reach, which locales exist and how pages are organized.

The Agility CMS MCP server, a Claude marketplace connector that gives AI assistants authenticated access to Agility, includes discovery and lookup tools for this kind of survey:

- `get_available_instances`
- `get_current_user`
- `get_locales`
- `get_containers`
- `get_sitemap` and `get_sitemaps`
- `get_page` and `get_page_models`

The listing says that the server's tools discover instances, locales, containers and sitemaps. Kwame asks in natural language, for example which instances and locales are available, and what comes back is bounded by the permissions of his own Agility account, which the server inherits.